After an outage, Marco replays a day of saved Claude API notifications through his billing job and needs to skip those already handled. His first attempt remembers `data.id`, and it wrongly discards different events that concern the same session.

The Claude API's beta webhooks supply a field for this job. The top-level `id` of a `BetaWebhookEvent`, the object that every webhook payload arrives as, is a unique event identifier meant for idempotency, so that handling one event twice can be detected. The `id` inside `data` is something else: it holds the ID of the resource named by the prefix of `data.type`, and it is deprecated. Marco keys on the outer field in plain Python:

```python
seen = set()

def is_new(payload):
    event_id = payload["id"]  # not payload["data"]["id"]
    if event_id in seen:
        return False
    seen.add(event_id)
    return True
```